**Keeping Claude Duet for Mac to a single account**

One account at a time is a limit that admins can place on Claude Duet for Mac. It has a side effect to plan for: any additional accounts are removed from the Mac. The limit comes from setting `disableMultiAccount` to `true` in a configuration profile for the `com.anthropic.aibo.macOS` preference domain, and the profile must enforce the value for it to count. It is among the keys for managing the app in Team organizations and in Enterprise organizations in the private beta.